**How to Start Using Lua LSP in Claude Code**

Lua LSP, found at claude.com/marketplace/plugins/lua-lsp in the Claude marketplace, brings the Lua Language Server into Claude Code as a source of intelligent assistance for Lua development. Getting it into use takes four steps.

1. **Check the Lua version of the project.** The plugin covers the range from Lua 5.1 to Lua 5.5, and it also covers LuaJIT. A project written for any of these falls within the stated support.

2. **Install the plugin.** Installation comes first, because the automatic behavior in the next step depends on it.

3. **Work with a .lua file.** After installation, the language server activates on its own when .lua files are being worked on, so there is no manual activation step at that point.

4. **Ask Claude for help with the code.** Requests are made in ordinary language. The marketplace listing says that Claude will then leverage the language server for accurate completions, error detection and navigation.

The listing suggests two prompts as examples. One is a navigation request:

> Find all references to this function

The other is a request for error detection:

> What's wrong with this Lua code?

Neither prompt names the language server or the plugin. Each one simply describes what the developer wants to learn about the Lua code at hand.